**Two telemetry action names lack the word "Account". Is that a typo or does it mean something?**

The names match a real difference in scope. `AddTelemetryDestinationWorkspace` and `RemoveTelemetryDestinationWorkspace` are the only telemetry destination actions on Claude Platform on AWS that aren't account-scoped. They apply to the workspace named in the route. The add action authorizes `POST /v1/organizations/telemetry_destinations/{id}/workspaces/{workspace_id}`, and the remove action authorizes `DELETE` on that same path. Both work only on a destination whose **Workspaces** option is **Selected**. The other seven telemetry destination actions, such as `GetAccountTelemetryDestination`, are account-scoped: a workspace ARN has no effect on them and they take `Resource: "*"`.